**Getting only the answer text out of a Claude reply in the shell**

A script that assumes the first content block of a Claude API response holds the answer can pick up the wrong block, since that position may be occupied by a thinking block. Matching on the block's type avoids the problem. With Anthropic's `ant` CLI, append a GJSON filter and ask for raw, unquoted output:

```sh
ant messages create --model claude-opus-5-6 --max-tokens 1024 \
  --message '{role: user, content: [{type: text, text: "Hello"}]}' \
  --transform 'content.#(type=="text").text' -r
```

The options doing the work are `--transform` and `-r`.